A newcomer to the Zoom Video SDK on Linux can learn it in four stages. The route starts with a universal 3-step pattern that applies to any feature (SDK Architecture Pattern), then moves to joining a session (Session Join Pattern). It continues with the point that Linux has raw data only and no Canvas API (Raw Data vs Canvas), and ends with handling YUV420 frames (Raw Video Capture). For finding one's way around the SDK there is a 5-level navigation map called Singleton Hierarchy. All are linked from the Zoom plugin's `video-sdk/linux` skill in anthropics/knowledge-work-plugins.